**Q: One model in our comparison formats its tool calls in a way our eval harness refuses. We've been counting those as that model being worse at tools. Fair?**

Not fair. In a `/claude-api hillclimb` loop that compares models for a Claude-powered app, a tool-calling convention that the harness rejects from only one model is a harness bug. It confounds the comparison, and it is not a capability difference.

Hold off on quoting any gap until you have classified failures separately for each model, which is how a failure mode triggered by only one of them becomes visible. Then report the gap twice: once with those rejected attempts included and once without them.